**Q: Can I pick Fable 5 as my advisor in Claude Code? I thought it had been taken out of the `/advisor` list.**

It came back. Claude Code 2.1.232 (August 13, 2026) offered Fable 5 as an advisor in `/advisor` again. Two things apply. The option is for organizations that have Fable access, and the usage-credits consent is set up through a different command:

```
/model fable
```

So if your organization has access, handle the consent with `/model fable` and choose Fable 5 in `/advisor`. Should the option be missing, confirm your organization's Fable access and check your version with `claude --version`.